The Claude Security plugin for Claude Code, announced in beta on Jul 22, 2026, scans code in three steps, as Anthropic describes it. The plugin maps the repository and sends agents to look for vulnerabilities. It then has separate agents verify each finding, so the agents that search are not the ones that do the verification.